Custom SPIFFE ID templates in Idira Secure Workload Access affect the federation rule you create for Workload Identity Federation with the Claude API. Write the rule using the SPIFFE ID you expect the template to produce. Afterward, confirm the expectation by checking the claims of a JWT-SVID, the token issued to the workload, whose `sub` should be the SPIFFE ID that the rule matches.